"Delete stored reflections," on Claude's Reflect page, removes saved monthly recaps, which are the summaries of your Claude usage on Free, Pro, Max and Ultra plans. It does not delete your chats. Your goals stay, as do the ratings and notes you sent as feedback and the record of the time you have Claude open. If memory is on, Claude may generate a new recap the next time you open the page.